Someone on the engineering channel of a language-exchange app posts a question: the team wants its conversation-starter feature on the October 2026 edition of Claude's interface, so which library release do they need at minimum?

The answer for the Anthropic Python SDK is 2.0.0. That release of the `anthropic` package is the first to send requests with Claude API version `2026-10-21`. Anything numbered below 2.0.0, including every 1.x release, does not use that API version.

The reason lies in how the SDK picks its API version. All Claude API requests use one, and the Python SDK sends the version that was current when its own major version (the leading number) came out. A newer 1.x release therefore won't get the team there. They move to 2.0.0, following Anthropic's guide "Migrating to API version 2026-10-21".